The office manager of a three-lawyer firm, who also looks after its laptops, is asked where on disk the regulatory tool keeps its client folders and its settings.

The regulatory-legal plugin from Anthropic's claude-for-legal repository keeps all matter data under one folder. The practice-level profile is a file at the top of it:

```
~/.claude/plugins/config/claude-for-legal/regulatory-legal/CLAUDE.md
```

Beside that file is a `matters/` folder. Each matter that is still open has its own directory at `matters/<slug>/`, where the slug is the matter's short name. Closed matters sit at `matters/_archived/<slug>/`, readable but not active.

A matter named `zenith-renewal` would be found in `matters/zenith-renewal/` while it is open and in `matters/_archived/zenith-renewal/` after it is closed, so the office manager checks both places when a lawyer asks for it.